**Third-party NIST evidence for Claude Enterprise**

Customers assessing Claude Enterprise against NIST SP 800-171r3 can obtain an attestation prepared by a third party, provided they do so under an NDA (non-disclosure agreement). Deciding whether it is suitable falls to the customer, because Anthropic states that the document carries neither the standing of a government authorization nor that of a CMMC certification. The document is titled "[Anthropic] 2026 NIST 800-171r3 Attestation Letter".